Programmatic tool calling on the Claude API starts with Claude writing Python code that calls a tool as a function. The code may hold multiple tool calls plus preprocessing and post-processing logic, and it runs in a sandboxed container through code execution. Tool results you supply along the way go to the running code and are not loaded into Claude's context window. Once all code execution completes, Claude receives the final output and carries on with the task.